An administrator at an airline compared his PingOne settings twice. Provisioning and sign-in appeared to use the same email field, yet crew schedulers still could not open their Claude seats.

His case is one for Claude's Support team. For Ping Identity SSO/SCIM email problems, which affect Enterprise plans and Console organizations using SCIM provisioning, Support should be contacted in four situations: SCIM and SSO attributes look identical but people still lack access; the email Claude recorded during SCIM provisioning for specific people needs confirming; ghost accounts (wrong-email seats) or rogue free orgs need cleanup; or an out-of-seats error appears despite available contracted seats. He should include the organization's domain, the affected person's email and screenshots of the attribute mappings.